One check decides whether a results page reveals what each eval case expects: can the Claude app being tested read the flow directory, which holds the page? A yes means no expected answers go on the page. A no means the expectation is placed next to the grade, still subject to the limits on displaying held-out (test-split) content. The check applies to an extra hillclimb results page, built in addition to `report.html` while the app is improved round by round.